Searching Anthropic's Compliance API Activity Feed for individual uses of your encryption key will turn up nothing, since that feed reports configuration changes and omits key operations. Look in your own cloud instead, where the audit log can record each operation Anthropic carries out with the key. If the logging needs enabling there, it appears among the setup prerequisites. This split applies to customer-managed encryption keys (CMEK).